Tomás builds a tool that turns architects' notes into material orders for small contractors. His cost estimate multiplies each Claude model's token price by an average request length, so the lowest-priced model always wins, even though some of its orders come back wrong.

The estimate leaves out failures. On Claude Platform, a failed task still bills its own tokens, then the retry bills again, and then there is whatever the failure costs downstream, which for Tomás means a wrong delivery of lumber. A per-token comparison shows none of this. When choosing or switching Claude models, the unit to use is cost per completed task. Tomás should run every candidate on his own traffic, add up the spend including failed attempts and retries, and divide by the number of orders that came out right.